"How many sets of lunges on Wednesday?" a user asks a strength training app, and the supporting passage shown under the answer is the entire week's program. The developer sends each plan to the Claude API as a list of pieces, one per week, and has tried rewording the prompt to get shorter references.

The fix lies in how the plan is divided. In a custom content document for Claude API citations (`source.type` set to `content`), every text block supplied is exactly one chunk, and a chunk is the smallest unit that Claude can cite. The API does not split the blocks further, so a week-long block can only be cited whole.

```json
"source": {"type": "content", "content": [
  {"type": "text", "text": "Wednesday: lunges, 3 sets of 10"},
  {"type": "text", "text": "Wednesday: rows, 4 sets of 8"}
]}
```

One block per exercise allows exercise-level citations, and one block per day makes a day the minimum.